**`.credentials.json` on Linux and Windows**

`.credentials.json` is the file that holds Claude Code's authentication credentials on Linux and Windows. Its location and protection differ by platform:

- **Linux**: `~/.claude/.credentials.json`, with file mode `0600`.
- **Windows**: `%USERPROFILE%\.claude\.credentials.json`, which inherits the access controls of your user profile directory. By default, those controls restrict the file to your user account.